**Q: How many questions are on the Teaching AI Fluency final quiz, and what do I need to pass?**

The final quiz for Teaching AI Fluency, a Claude Academy course, has 12 questions, and the passing score is 80% or higher. Work that out against the question count before you start. If every question counts equally, 9 correct answers out of 12 is 75%, which falls short, while 10 out of 12 is about 83%, which clears the bar. On that assumption you could miss two questions and still pass. Reaching 80% is also what gets the course's completion badge added to your account.